**If our Owner disables plugins org-wide, the ones I added to Cowork myself should keep working, right? The company didn't install those.**

No, they stop too. When a Claude Team or Enterprise organization turns plugins and skills off under **Policy** in **Organization settings**, Cowork tasks on members' computers start without plugins, and that includes plugins members added to Cowork themselves. Those tasks also start without the skills that sync from claude.ai.

The exception you may have in mind applies to the **Code** tab of Claude Desktop, where plugins a member installed with Claude Code on their own computer still load. Be aware also that Claude Desktop may remove the synced plugins and skills it saved on your computer, along with changes you made to them, and those changes aren't restored later.